The board of a community theater asked its volunteer developer to cut the Claude API bill for the box-office FAQ bot. He profiled the traffic and found nothing worth touching, and he now feels pressure to hand over some tweak so the effort shows.

In a cost-optimization pass, a lever (a candidate cost change) has to clear the ranking floor to be recommended. When none does, the changes deliverable is the plain statement "no changes recommended", and the workflow counts that as a successful outcome. Manufacturing a lever to fill the space is what it rules out.

He still delivers the cost profile and plan: the scope, quality bar and baseline, the token profile, and the levers he skipped with his reasons. The same three words can also close the report, in the section for next steps and approvals.